Lucía sells scheduling software and has been handed a hospital group to pursue. She knows little about it, colleagues have scattered notes in several places, and she doesn't know whom to approach or what to write.

Anthropic's Sales plugin, from the anthropics/knowledge-work-plugins repository, has four skills for this. `account-research` researches a company or contact and returns an overview, recent news, likely priorities and fit against the ICP, the ideal customer profile. `account-context` gathers one brief on an account from CRM data, email, docs, transcripts and team chat, which pulls the scattered notes together. `stakeholder-map` maps the people in a deal: roles, influence, sentiment, who's missing and the best way in. Once she has a target, `draft-outreach` drafts a personalized email or multi-touch sequence, and adds the contact to a sequence when asked.